`headers_wo_version` is a number argument on the Anthropic Terraform provider's `anthropic_telemetry_destination` resource. Terraform never stores the write-only `headers_wo` map, so adding, changing or removing a header means editing the configuration and also changing `headers_wo_version`. It can be any number. After a change, the provider sends every configured header in place and removes the others. The number itself is not sent to the API.

```terraform
headers_wo         = { authorization = "<value>" }
headers_wo_version = 2
```